Before renewing his subscription, a property manager wants to know whether his plan lets Claude open the lease PDFs that tenants send him by email. The answer depends on which plan he pays for. Working with Gmail attachments in Claude, where Claude downloads a file attached to an email through the Gmail connector and then reads or works with it, is available on five plans: Pro, Max, Ultra, Team, and Enterprise.

If he is on one of those, he connects Gmail on the Connectors page in Claude and asks about a lease attachment, with code execution and file creation switched on in chat. On Team or Enterprise, an Owner or Primary Owner has to enable the connector first, and opening attachments isn't available in every organization.